At a regional bank, identity engineer Felipe manages the company login that employees use to reach Claude. He wants that same login system to be the one that vouches for employees when Claude connects them to a vendor's connector.

This arrangement is an identity provider-issued assertion in Enterprise Managed Auth, available on Claude Team and Enterprise plans. An identity assertion is the signed JWT that Claude presents to the vendor's authorization server in exchange for an access token. In this kind, the customer's identity provider issues and signs the assertion under its own issuer URL. It applies to a user who signed in to Claude through the organization's single sign-on (SSO). Identity provider-issued assertions work with Okta today. The bank's workspace in the vendor's product needs to trust the identity provider's issuer URL.